**Q: Claude Code answers my prompts, but how can I tell it's going through our LLM gateway and not my own claude.ai account?**

Launch `claude` from the shell where you exported the gateway variables, so that it inherits them. Send a message, then run `/status` and read two lines on the **Status** tab.

`Anthropic base URL` should display your gateway's address, which confirms that requests are routed there. When that line is absent, the variable never reached the session.

An `Auth token` or `API key` line should name the variable you set, either `ANTHROPIC_AUTH_TOKEN` or `ANTHROPIC_API_KEY`. That confirms the gateway credential is the active one rather than a saved claude.ai login.